**Case study: finance asks for December 2025 Claude usage**

A controller wants token usage for December 2025 from two deployments, one on Claude Platform on AWS and one on Claude Models on Google Cloud (Anthropic managed).

The analyst starts with the Usage and Cost Analytics API (beta), `GET /v1/organizations/analytics/usage` and `GET /v1/organizations/analytics/cost`, because both platforms offer it. Its `starting_at` must fall on or after 2026-01-01 and within the last 456 days, so December 2025 is out of range. The Admin API's legacy reports have no date floor, which turns the question into which platform has them.

On Google Cloud, one of the two exists: the legacy usage report, `GET /v1/organizations/usage_report/messages`. The analyst calls it through the organization-level base URL with Google Cloud credentials, since Admin API keys don't work on this platform. The account needs `roles/claude.admin`, the only predefined role that grants permission for that report and for the analytics endpoints. If the controller follows up with a request for December's dollars, this route ends, because Google Cloud has no legacy cost report.

On AWS, neither legacy report is available, so these endpoints can't answer for December 2025. Dates inside the analytics range can be read. Those requests go through Amazon's gateway, signed with the analyst's AWS credentials and authorized by the IAM actions `ListAccountUsage` and `ListAccountCost`, and each one covers only the workspaces in its endpoint's region. An Admin API key or an OAuth token would not work there.